**`/rewind` after a tool use or thinking block mismatch**

In Claude Code, `/rewind` (or pressing Esc twice) steps the conversation back to an earlier checkpoint. It is the recovery for mismatch errors such as `API Error: 400 orphaned tool_result in conversation history`: pick a checkpoint before the corrupted turn and continue from there. Users of Opus 4.7 or Opus 4.8 should run `claude update` before rewinding. Claude Code versions older than v2.1.156 can raise the error during normal tool use, and in that case `/rewind` doesn't clear it.

```text
claude update
```